**Q: My understanding is that the Cottages plugin for Claude is only for couples' getaways by the sea, and that you still have to go somewhere else to book. Have I got that right?**

Not according to the plugin's listing in the Claude marketplace. Cottages, which finds UK holiday cottages, says it covers both coast and countryside, and it describes its range as running "from romantic hideaways to big family stays." Inland properties and larger groups are therefore part of what it advertises. On booking, the listing says you can discover real availability, compare favourites and book "all in one easy place." It also claims clear pricing and verified reviews. All of these points are the listing's own description of the service.